`accepted_risk` and `control_failed` are the two `status` values that distinguish a pair of otherwise identical sample Security posture rules, both reading the Compliance API Activity Feed. The first alerts when someone accepts the risk of not meeting a security control, so that a second person can review the decision:

```sql
type == "org_security_control_attestation_updated"
AND status == "accepted_risk"
AND actor.type != "system_actor"
```

Replace the middle line with `AND status == "control_failed"` to alert when a control is attested as Failed, so that someone follows up on it.